A research librarian is comparing tools for a document project and has a short checklist. He needs to set up where the documents come from, see how far along their processing is, look for relevant material, and then pull up the documents he finds. He wants to know whether one tool covers all four steps.

Unstructured Foundation, a plugin in the Claude marketplace on claude.com, names exactly these capabilities. According to its listing, it "Provides MCP access to source setup, processing status, document search, and document retrieval." MCP is the interface through which the plugin makes these functions available. Source setup answers his first need, and processing status lets him check on the processing of documents. Document search finds material among the processed documents, while document retrieval fetches the documents themselves. Each item on his list corresponds to one of the four capabilities that Unstructured Foundation offers over MCP.